**Our team lead wants our Rust Claude client to use the TLS library that's already installed on our servers. Is that a code change or a build change?**

It's a build change. TLS is the encryption layer for HTTPS connections, and the Anthropic Rust SDK (the `anthropic` crate, currently in beta) has a Cargo feature that chooses which library supplies it. A Cargo feature is an optional piece of a crate that you switch on by name. Run this in your project:

```bash
cargo add anthropic --features native-tls
```

With `native-tls` turned on, the SDK uses the operating system's own TLS library in place of rustls.